Claude in Chrome can still be switched off from a single Claude Code command when it is on, using `/config chrome=false`, but the matching command for enabling it by default now points you to the /config panel. Version 2.1.285 of Claude Code made that change on September 29, 2026, and the command it redirected is `/config chrome=true`.